**Why does MCP Events have three delivery modes? Does my server have to implement all of them?**

You don't need all three; none of them is mandatory. The Beta Events extension of the Model Context Protocol defines poll, push and webhook delivery because deployments have different limits. A serverless server can't keep a connection open for every subscriber. A client behind NAT can't receive a callback. A cost-sensitive client shouldn't be polling.

As the server author, you choose per event type: each one lists any non-empty subset of the three modes, so one event type might offer only poll while another offers push and webhook. The client SDK then selects a listed mode that it is able to use.